Final results in async tools on the Messages API have no marker of their own. Any `tool_result` block other than one with `status: "running"` counts as final and ends the call that its `tool_use_id` names. This plain block closes call `toolu_01`:

```json
{ "type": "tool_result", "tool_use_id": "toolu_01", "content": "227 passed, 1 failed: test_login" }
```

The block looks like an ordinary tool result. Async tools, which let an application answer a slow custom tool call now and deliver its outcome later, need Claude Opus 4.8 or a newer model.